**`Workflow` tool versus `multiagent.workflows`**

The `Workflow` tool belongs to Claude Code and powers Claude Code's own dynamic workflows. It is not how Claude Managed Agents (beta) does it. On a Managed Agents agent, dynamic workflows are a separate feature with the same name, configured in the agent's top-level `multiagent` field rather than in `tools[]`:

```python
multiagent={"type": "multiagent_20261001", "workflows": {"type": "enabled"}}
```

With this setting, which Amazon Bedrock does not accept, the agent can write a program that the server runs in the background across many agents.